The `Tab Context` footer turns an application's structured tab report into text that Claude can read. It belongs to the browser use tool (`browser_toolset_20260801`) of the Claude API. When one `tool_result` holds a text block together with a `browser_state` block (the list of open tabs), the API adds the footer below that text, leaving a blank line between them. Claude thereby gets the current tabs without calling `list_tabs`. Rendering is the API's job: your executor supplies `browser_state` and does not append the footer text itself.